A script that signs out many Claude Enterprise members draws on the same rate limit as the organization's other Admin API calls, because sign-out isn't given a limit of its own. Going over the shared limit produces status 429. To learn when another attempt at the beta request `POST /v1/organizations/users/{user_id}/sign_out` should be made, read the `retry-after` header on that response.